A test that already failed on the old runtime does not count as a regression after a same-stack upgrade, such as Java 8 to 17. What matters is the comparison with the baseline, the record of the tests' results on that old runtime. More failures than before earns the label "worse than baseline", while keeping every previously passing test passing, with none missing, earns "matches baseline". The live progress pane of Claude Code's code-modernization plugin applies these labels to modules during an uplift.